**Q: My plan was to set a timer for whatever `ttlMs` the MCP server gives me and refresh the tool list in the background each time it fires. That's what the field is for, isn't it?**

It isn't meant that way. The Model Context Protocol proposal SEP-2549 (created 2026-04-09, status Final) says clients SHOULD NOT treat `ttlMs`, the millisecond time-to-live on a result, as a polling interval that triggers automatic background refetches. It is a freshness hint: check freshness at the moment you need the list, and re-fetch only if the cached copy is stale.

If your implementation chooses to poll anyway, it SHOULD apply jitter and backoff. The current MCP specification takes precedence over this historical record of the accepted design.